An application written against Bedrock Converse or InvokeModel talks to Claude through Amazon Bedrock `bedrock-runtime`. One that sends requests to `/anthropic/v1/messages` is using the Messages API on Amazon Bedrock `bedrock-mantle`. When the paths have the form `/v1/{endpoint}`, the application is calling the Claude API, and the AWS offering with that surface is Claude Platform on AWS, which Anthropic operates.